IDs and change types come back, but no words. A craft brewery's developer is listing past snapshots of the mash-schedule note that her batch-planning agent keeps, and she needs the actual text to show the head brewer.

In Claude Managed Agents memory stores (public beta), those snapshots are memory versions, and `memory_versions.list` returns metadata only by default. The text is available in two ways through the Python SDK. Passing `view="full"` includes `content` in the listing, which suits reading many versions:

```python
versions = client.beta.memory_stores.memory_versions.list(
    store.id, memory_id=mem.id, view="full"
)
```

Fetching a single version by ID suits the case where she already knows which one matters:

```python
version = client.beta.memory_stores.memory_versions.retrieve(
    version_id, memory_store_id=store.id
)
print(version.content)
```

A version that has been redacted has its `content` cleared.